A fundraising officer at a charity tried a new email subject line for a month, and it performed no better than the old one. He feels the effort was wasted and plans to mention it to nobody. The performance-report skill in Anthropic's Marketing plugin advises the opposite: document all tests and results, regardless of outcome, and share the learnings across the team, because failed tests are valuable information. It also addresses his exact case, saying "A test that confirms the status quo is not a failure — it builds confidence in your current approach". Following that advice, he would write down the test and its result and tell his colleagues that the existing subject line held up against the alternative.